**`toolPolicy` left unset or narrowly wildcarded for GitHub write tools**

`toolPolicy` in the local GitHub connector's `managedMcpServers` entry decides when Claude asks before calling a write tool in Claude Desktop on third-party inference. With no policy, Claude asks the user before each call to a write tool outside Auto mode, and the prompt can offer an approval for the rest of the task. An `allow` for a wildcard narrower than `"*"`, such as `"issue_*"`, covers no write tool, so Claude goes on asking.